**Pinned and unpinned plugins behave differently when an upload goes wrong**

In the Claude Platform Plugins API, setting `served_version_id` chooses the version that members get and pins the plugin. The pin is permanent. Whether a plugin is pinned changes both the risks of an upload and the repair for incomplete registration, where registration is the server step that makes a version's skills usable in claude.ai.

For an unpinned plugin, uploads carry a risk. The API can upload versions only for an organization-owned plugin in a `manual` marketplace, and members can lose such a plugin to content scanning after an upload. Unpinned plugins are also the only ones whose uploads can return `503` with `error_code: "registration_pending"`, meaning stored but not fully registered. The remedy is to upload the same files again. That reruns registration and adds an identical version, normally served at once, so the scanning risk returns.

For a pinned plugin, an upload registers nothing, and neither does setting the version that is already served. To repair registration, upload the files as a new version and then set `served_version_id` to that version.

A plugin can move from the first state to the second during recovery. If you stop retrying after `registration_pending` and an earlier version worked, setting `served_version_id` to it makes the server register its skills again. You cannot undo the pin that results.

No field reports whether registration completed, and an upload that failed some other way can leave it incomplete too. When members cannot use the skills, rule out the version's scan and the plugin's installation settings before you choose either repair.